Hector sells restaurant smallwares through a store platform that is neither Shopify nor Wix. His listings have bare part numbers for names and many photos without any text description, and he assumes bulk cleanup is out of reach for him.

It is still available. In Anthropic's small-business plugin, the seo-ai-visibility skill includes a catalog refresh, a bulk pass that scores every product and rewrites the worst. Shopify and Wix are its connected paths. For any other store, Claude is told to ask for the product export, which most platforms have, and to return a corrected file for import.

Hector exports his products to CSV and sends the file. Claude sends back a version with four things rewritten: the titles, the descriptions, the image alt text and the SEO fields. That corrected CSV is what goes back into his store.